Automatic recovery in Inference hooks covers circuit breaker trips and nothing else. In a Claude Enterprise organization, it can resume enforcement after the breaker tripped on sustained failures of the AI security server. It never reverses a decision made by a person: when you switch **Enforce verdicts** off yourself, enforcement remains off, however healthy the server is, until you switch it on again.